**`content()` return types on Java message unions (Claude API SDK v3)**

`content()` on a `MessageParam` returns a `MessageContentParam` in v3 of the Java SDK (API version `2026-10-21`). On a `BetaMessageParam` it returns an `Optional<BetaMessageContentParam>`, because a beta system message is allowed to have no content. `role()` on the union is the same as in v2. Three other accessors have moved: `_role()`, `_content()`, and `_additionalProperties()` now belong to the class for the message's role, and you obtain that class from `asUser()`, `asAssistant()`, or `asSystem()`.